Developers working with the Zoom Video SDK often ask on forums how a license gets assigned to a user, and why a particular feature fails on a given account. Both of these questions are the starting point of "Video SDK Licensing and Account Prereqs", a reference inside the video-sdk skill of the Zoom Plugin. That plugin is a partner-built Claude plugin for planning, building and debugging Zoom integrations, published in the anthropics/knowledge-work-plugins GitHub repository.